Step 4 of the `start` skill in Anthropic's bio-research plugin is titled "Optional Setup — Binary MCP Servers." It tells Claude to mention that two additional MCP servers are available as separate installations: a genomics platform (`~~genomics platform`) and a tool database (`~~tool database`). Each one requires downloading a binary file, and both are optional.